**Q: For a changelog entry in anthropic-sdk-rust, a `BREAKING CHANGE:` footer in the body marks it as breaking, same as in a commit, doesn't it?**

It doesn't. The repository's CLAUDE.md says a footer in an entry's body has no effect, so only a `!` marks an entry as breaking.

Entries apply if `.version-manifest.json` exists. Every PR must then add one or carry the `skip-changelog` label, or CI fails it. An entry is a new file in `.changelog/` under any name, such as `close-socket.md`. Its first line is a Conventional Commits subject:

```
fix(client): close the socket on timeout
```

A blank line and a Markdown body, such as migration notes, can follow. Release automation moves the entry into `CHANGELOG.md` when it sets the version, so you don't edit that file by hand.